**A ferry terminal's router that nobody is allowed to reconfigure**

The server at a ferry terminal sits behind a router managed by the harbor authority, and the developer of a timetable-adjustment agent can't open a port on it. Outbound web requests work fine.

That network suits the always-on pattern for self-hosted workers in Claude Managed Agents, a beta feature on the Claude API and Claude Platform on AWS (beta header `managed-agents-2026-04-01`). A worker is the process that claims sessions from a queue. In always-on mode, it is a long-running process that polls the queue continuously and makes only outbound HTTPS requests, so no endpoint is exposed to Anthropic.

The developer can pick either kind of ready-made worker, since the `ant` CLI worker and the SDK workers for Python, TypeScript, and Go all support always-on polling. The webhook-triggered alternative wouldn't fit, because it requires an endpoint that Anthropic can reach.